**The AI security server: a long-running service that verifies signatures**

An AI security server is the HTTPS service that Anthropic calls in Inference hooks, a feature for Claude Enterprise organizations only. It runs continuously, receiving signed requests and answering with verdicts, and is not a one-shot request. Signature verification can rely on standard-library HMAC, which in Python takes four imports:

```python
import base64
import hashlib
import hmac
import time
```

The alternative is a verification library from the Standard Webhooks project, which publishes them for most languages.